**Plugin updates on SSH hosts and in WSL**

Automatic plugin updating extends to SSH hosts and WSL in Claude Desktop on third-party (3P) version 20.3155.0 or later, or 19.39161.0 or later with the Enterprise Admin Console. Claude Code updates the plugins that are installed on a Linux or macOS SSH host, or in WSL, with their hooks, and doesn't ask the user. The three Claude Desktop keys that stop updates in local Code sessions work there too: `disableAutoUpdates`, `disableNonessentialTelemetry` and `userPluginMarketplacesEnabled`. `DISABLE_AUTOUPDATER` in the device's managed settings doesn't stop them.